**Q: My MCP server writes tasks to a replicated store that takes a moment to catch up. Can I hand the client a task ID right away and let the store settle in the background?**

Not under SEP-2663, the MCP Tasks Extension proposal created 2026-04-27. `CreateTaskResult` is the response that gives the client a task handle instead of a final `tools/call` result, and a server MUST NOT return it until the task is durably created. The test is concrete: a `tasks/get` for the returned `taskId` would have to resolve. In an eventually consistent environment like yours, the server MUST wait for consistency before it responds.

SEP-2663 has Final status and records the design as accepted. Check the current MCP specification for any requirements changed since then.